**`claude doctor`: API connectivity section**

`claude doctor` gained an API connectivity section in Claude Code 2.1.331. The section reports whether the API can be reached and includes the HTTP status or the error that came back. If no test was carried out, it gives the reason instead of a result.

```bash
claude doctor
```